**Decision guide: four choices when building on the Claude API**

The reference answers in the Claude Cookbook guide to retrieval augmented generation (RAG), published in July 2024, address several choices that developers face. Each entry below gives the decision and what it turns on.

**Which Claude model should handle the task if latency matters?** Choose the model that matches the specific need. Anthropic's Claude models vary in what they can do and how they perform, so the pick determines how speed is balanced against output quality. Matching the model to the job is one way to cut latency, the wait for a response.

**Should the prompt be protected against leaks?** A prompt leak exposes information held in the prompt. Two factors go on the scale. One is the risk that sensitive information leaks. The other is the effect on model performance, because protection adds complexity.

**How should an eval set be built?** An eval set is the group of test cases used to measure a system. Prefer volume with automation: many test cases with automated grading are better than a smaller number with high-quality human grading.

**How can the response be kept short or steered?** These are separate controls.

| Goal | Control |
|---|---|
| Short output | `max_tokens`, which limits output length |
| Guided output | Pre-filling part of the response as an assistant message in the messages list |

The pre-filling entry describes what could be done with Claude 3-era models as of July 2024.